An administrator should not rely on Claude Code permission rules or hooks delivered by Anthropic to govern tasks and chats in Claude Desktop on 3P with the Claude API (`inferenceProvider` set to `anthropic`). Those rules and hooks have no effect on tasks and chats. This holds even though, from version 20.24353.0 onward, beginning a task or chat in the Claude tab may lead the app to request the settings that contain them, the Claude Code server-managed settings.